A single response longer than 128K tokens exceeds what Claude Opus 5.6 returns on the synchronous Messages API. Nine other models can go up to 300k output tokens on the Message Batches API: Claude Haiku 5.5, three Sonnet models (5.5, 5 and 4.6) and five Opus models (5.5, 5, 4.8, 4.7 and 4.6). The feature is in beta and is enabled by the header `output-300k-2026-03-24`. Claude Opus 5.6 is absent from that group of nine.